**Editing a system prompt: before and after**

A property company's agent on Claude Managed Agents (beta, header `managed-agents-2026-04-01`) reviews leases. Its `multiagent` block has type `multiagent_20261001`, which Amazon Bedrock doesn't offer, with `workflows` enabled. The agent can therefore start workflow runs: background executions of a program it writes to run many agents and combine their results.

The first draft:

```text
You review leases. Use workflow runs. Ask me before starting one.
```

The revision:

```text
You review leases. When you're asked to review more than a few leases, start a workflow run that reads them in parallel and combines the findings. Review one or two leases yourself, without a run.
In a run, use one agent per lease. Then have a second agent review every lease, not only the ones where the first agent found something, and look for what the first agent missed. Anything that fails the review gets redone and reviewed again.
One agent failing must not fail the run. If an agent fails to read a lease, list that lease as not covered. When the run ends, tell me which leases weren't covered.
Give the run a one-hour time limit.
Before you start a run, describe its phases and how many agents each one runs. Then wait for my go-ahead.
```

The first paragraph draws a boundary that the draft lacked. Each agent in a run spends tokens, so the prompt names the jobs large enough for a run and the small ones to do directly.

The second fixes the split and the check. The reviewer sees all leases, including those with no findings.

The third and fourth cover failure and time in ordinary language, so an unread lease is reported as a gap.

The last is a clearer request than "ask me", but it is still a request. The agent determines when a run begins, no approval step comes first, and nothing enforces the wait.